**Q: I'm new to this. My app on Claude Sonnet 5.5 analyzes documents in the background, and nobody is waiting on it. Should I just choose the highest effort since speed doesn't matter?**

Start at `high` instead. Effort is the Messages API setting (`output_config.effort`) for how many tokens Claude spends, and Claude Sonnet 5.5 supports all five levels: `low`, `medium`, `high`, `xhigh` and `max`. A workload that is neither agentic nor latency-sensitive, like yours, should begin at `high`, which is also the default on the Claude API. Go to `xhigh` or `max` only where your evals show a quality gain, since higher levels spend more tokens. If you later add chat or another latency-sensitive feature, start that one at `medium` or `low`.